# Troubleshooting Guide: Matching Zoom Symptoms to Known Quirks

When a Zoom integration misbehaves, the cause may be a documented limitation. The partner-built Zoom plugin in Anthropic's knowledge-work-plugins repository lists such gotchas in its "Known Limitations & Quirks" reference, and the checks below come from it.

**If a recording never appears,** look at how long it ran. Zoom does not save recordings under 3-5 seconds, whether they are cloud recordings or local ones made via the SDK. Keep the recording going for 5 seconds or more when the session is very short.

**If video is slow in a Video SDK app on the web,** count the rendering controls. One control should serve all videos. A design with one control for each participant leads to severely degraded performance.

**If the camera or microphone does not work on an iPhone,** confirm that the app has the camera and microphone entitlements that iOS requires. When the trouble is with background audio, check for the special configuration that iOS needs for it.

**If the camera or microphone does not work on Android,** confirm that the app obtains runtime permissions for both. Android builds may also need ProGuard rules.

**If a feature fails on a headless Linux machine,** meaning one that runs without a display, check whether the X virtual framebuffer (Xvfb) is in place. Some features require it for headless operation.

**If the Linux interface cannot be customized as far as on other platforms,** the limit is expected. The reference describes UI customization on Linux as limited by comparison.

For problems outside this list, the reference points to the Zoom developer forum at https://devforum.zoom.us/, where known issues can be searched, and to support at https://devsupport.zoom.us/.